An operations lead at a printing company is about to receive a customer's secret plans. The agreement demands that her team encrypt every communication and keep physical logs, and she doubts her staff can do it.

The triage-nda skill, in the Legal plugin of Anthropic's knowledge-work-plugins repository, names both demands as examples of impractical requirements. Its check on the obligations of the receiving party, the side that is given confidential information, says a non-disclosure agreement should impose no onerous obligations like these.

The same check sets out what is expected. The standard of care is reasonable care, or at least the same care the party gives its own confidential information. Use is limited to the stated purpose. Disclosure is limited to those with a need to know who are bound by similar obligations.

Her counsel can screen the draft with `/triage-nda`.